**Glossary: four terms in Claude API tool use, each with its pitfall**

**Tool input.** The JSON arguments that Claude produces when it calls a tool. Its serialized text is not stable from one Claude model version to another, because versions escape forward slashes and Unicode characters differently. Code should work with parsed values.

**`thinking` and `redacted_thinking` blocks.** Content blocks that can appear in Claude's assistant message next to a tool call. In the latest assistant message they cannot be modified. An application that alters them and sends them back when continuing after a tool call receives a 400 `invalid_request_error`.

**`tool_result` block.** The block in which an application returns a tool's output to Claude, answering a `tool_use` block. Claude is trained to regard instructions found in this content as third-party material that may be untrusted. When developers write their own directions into it, such as a line telling Claude to summarize in French, Claude may refuse to act on the result, even though the directions came from the application.

**Mid-conversation system message.** One of two places where an application can give Claude instructions without putting them in a tool result. It is available only on supported models, so a developer has to confirm support for the model in use before relying on it. The other place is a `user` turn that follows the `tool_result` block.